A research operations coordinator inherits a finished study from a teammate who moved to another project. Before anyone interprets it, he needs to see what was asked, how participants were grouped, and how to get the data out.

The study lives in Remesh, a research platform for structured conversations with hundreds of participants. The Remesh connector for Claude includes seven tools for retrieving conversation content and data.

Four of them name the conversation or its messages: `get_conversation`, `get_conversation_messages`, `get_message`, and `get_conversation_meta_stats`. Questions and audience segments, the groups into which participants are divided, have `get_basic_question_info` and `get_basic_segment_info`. For export there is `export_conversation_data`.

Together these names cover his checklist of content, questions, segments, and data. Because access is permissioned through his Remesh account, he can see the study only if that account can access it.